**How to write the wait and quality rules for a Claude latency search**

These steps apply when you weigh many latency changes to a Claude workload on an eval and need pass criteria agreed before comparing anything. A configuration is one combination of model, effort and thinking. A pass runs several configurations over the same tasks, interleaved, with the current setup always included.

**Step 1: Get the noise.** Run the current setup alone, twice, side by side on identical tasks. The difference between the two runs gives you the noise in seconds and the noise in quality, which the rules below rely on.

**Step 2: Name the wait.** State which wait you are optimizing and the percentile you will read it at. If the user also watches a second wait and has a limit on it, record that limit and hold it to the same test you use for the quality bar. If there is a target, define meeting it. One option is to require the point estimate to be under the target in every pass.

**Step 3: Set the quality bar.** Write the number, either the user's choice or the default, together with its test. For example, the lower end of the interval over tasks must be at or above the bar. Use the bar to decide what you keep, never to exclude a change from testing.

**Step 4: Handle close calls.** When a point estimate lands within the noise of the bar, above or below, run another pass before calling it. If it remains inside the noise, report the configuration as undecided.